**Jotform's submission tools**

Among the tools in the Jotform connector for Claude, four carry the word submission in their names:

- `create_submission`
- `list_submissions`
- `export_submissions`
- `analyze_submissions`

A submission is a response sent through a form. The connector's Claude marketplace listing names these four in its Tools list and gives reviewing and analyzing submissions as one of the connector's uses.